The stage manager at a community theater asked Farid for an assistant that keeps the prop inventory tidy, with a say over which ready-made abilities it gets. Farid searched the environment settings for such a switch and found networking options there.

On Claude Managed Agents (beta, header `anthropic-beta: managed-agents-2026-04-01`), that choice belongs to the agent. The `tools` array in `POST https://api.anthropic.com/v1/agents` takes an entry of type `agent_toolset_20260401`, the built-in agent toolset, and that entry decides which built-in tools the agent may use. This raw HTTP body shows the placement:

```json
{
  "name": "Prop Inventory Agent",
  "model": "claude-opus-5-6",
  "tools": [
    {
      "type": "agent_toolset_20260401",
      "default_config": { "enabled": true, "permission_policy": { "type": "auto" } },
      "configs": [
        { "name": "web_fetch", "enabled": false },
        { "name": "web_search", "enabled": false }
      ]
    }
  ]
}
```

Under the `auto` policy, a call can pause for approval. In unwatched runs Farid should answer `deny`, and he should never answer `allow` to every paused call.